**Q: Is there a middle ground between letting Claude skip tools and pinning it to one? I want "use a tool, but you choose."**

Yes, that is the `any` option of the Claude API's `tool_choice` parameter. In the Python SDK:

```python
tool_choice={"type": "any"}
```

Claude must call one of the tools you provided, and it picks which. Compare `auto`, where Claude may call no tool at all, and `tool`, where you name the tool that has to be used.

`any` counts as a forced mode, just like `tool`, so model support is limited in the same way. Claude Haiku 5.5 accepts it. Claude Opus 5.5, Claude Sonnet 5.5 and Claude Fable 5.1 reject it with a 400 error; the alternatives there are `auto` with an explicit instruction naming the tool, `"strict": true` on the tool definition, or structured outputs (`output_config.format`).